**My spreadsheet assumes that cached reads cost 10% of input on every Claude model. Is there an official list I can check that against, along with batch rates?**

Yes: the Claude Platform Pricing page, https://platform.claude.com/docs/en/about-claude/pricing, carries the full price list, with batch discounts and prompt caching rates included.

Your spreadsheet needs a fix, since the price of a prompt caching read varies by model. The 10% figure works for Claude Fable 5, where a cache read is $1 per million tokens against a $10 base input price. Claude Fable 5.2 reads cost 2.5% of base input, and Claude Opus 5.6 and Claude Sonnet 5.6 reads cost 5%. Batch API requests are 50% off. Look up each model's rate on the Pricing page instead of reusing one percentage.